The owner of a small coffee roastery looks at her wholesale pitch and notices that its blue slides could belong to a bank or a software vendor. She also used four colors in equal amounts.

Both problems are covered by the pptx skill in Anthropic's anthropics/skills repository, the instructions Claude loads when making PowerPoint decks. It tells Claude to pick a bold palette informed by the content and not to default to generic blue. Its test fits her case: if the colors would still "work" in a completely different presentation, the choices are not specific enough.

On proportion, the skill puts dominance over equality. One color should carry 60-70% of the visual weight, joined by 1-2 supporting tones and one sharp accent. All colors should never get equal weight.